The author of a pub trivia generator is reviewing a teammate's design note, which says, "No server-side tool ever runs on malformed arguments." The generator uses `claude-opus-5-6` on the Claude API with several server tools, code execution among them, and she wants to know if the sentence is accurate.

It needs a qualifier. Strict tool use, enabled by `strict: true` on a tool definition, makes Claude's tool inputs follow a JSON Schema, although a strict call might still fail to match. For a server tool in strict mode, the rule is that it runs only on a call that matches. Code execution is the exception. A correct note would read: "Our strict server tools run only on matching calls; we don't count on that for code execution."